**Header or body: placing Claude beta names on Amazon Bedrock**

Enabling an experimental Claude feature on Amazon Bedrock starts with checking which API is being called. Requests to `bedrock-mantle` endpoints (Claude in Amazon Bedrock) carry the names in a header, `anthropic-beta`. Calls through the InvokeModel API put them in the body instead, as an array with one beta name per element. That array is spelled with an underscore, as in `"anthropic_beta": ["feature1", "feature2"]`.